"Hot" is the bucket in the speed-to-lead skill of Anthropic's Small Business plugin for an inquiry that fits the owner's profile and shows urgency. A Hot inquiry is routed to a human now. The skill lists five default signals: explicit timing such as "this week," "urgent" or "our system is down"; a named budget or an approved project; questions about availability or start dates; a repeat customer or a named referral; and a deal size well above the owner's average.